The earnings-analysis skill in Anthropic's earnings-reviewer plugin (anthropics/financial-services repository) requires, through its best-practices guide, that an earnings update provide updated forward estimates. These cover both the current year and the next year, with old vs. new estimates clearly shown and an explanation of what changed and why. When the company has provided guidance, changes to it should be analyzed and quantified. When there is no guidance, the report should note that explicitly.